A developer demoing a customer-feedback sorter wants teammates to watch the agent in a browser instead of a terminal. The console on a self-hosted Claude Managed Agents server offers that view, but it needs single sign-on.

For a trial on the Docker Compose development stack, the release ships a mock sign-in provider. Port 8080 on the machine must be free. In the terminal he uses for `docker compose`, he restarts the stack with:

```bash
export COMPOSE_FILE=docker-compose.yml:docker-compose.oidc.yml
docker compose up --build -d
```

The `export` applies to that terminal alone, so any new terminal opened for `docker compose` needs the line again. The console is then at `http://127.0.0.1:8400/`. He loads throwaway data only, because the mock provider gives an administrator's token to anyone who reaches it.